**Q: Go SDK, all versions of one skill. Which call?**

Use `client.Skills.Versions.List` in the Anthropic Go SDK (anthropic-sdk-go). Its arguments are a `context.Context`, the skill ID as a string, and an `anthropic.SkillVersionListParams` value. The request behind it is GET /v1/skills/{skill_id}/versions. What comes back is a paginated value of type `*pagination.PageCursor[anthropic.SkillVersion]` plus an error, so don't declare the result as a plain slice of versions. `client.Skills.List` is a different method: it calls GET /v1/skills and lists the skills themselves.

```go
// client is your SDK client, skillID is a string,
// params is an anthropic.SkillVersionListParams
page, err := client.Skills.Versions.List(ctx, skillID, params)
// page is *pagination.PageCursor[anthropic.SkillVersion]
```